**Q: A user on Windows typed @ in Claude Desktop and saw other apps' windows in the list. What does Claude receive, and how do I switch that off?**

That feature came with Claude Desktop v20.24353.0 (2027-01-05), which added other apps' windows to the @ menu in the Claude tab on Windows for third-party (3P) deployments. When a user picks a window from the menu, Claude gets a picture of that window.

As the administrator, you turn it off by setting `quickEntryScreenshotsEnabled` to `false`. The release described the feature for Windows and for the Claude tab.